# Deficiencies and Significant Deficiencies in Internal Control

SOX Section 404 requires management to assess internal controls over financial reporting, including whether any deficiencies exist and how severe they are. The audit-support skill in Anthropic's finance plugin ties this evaluation to the conclusion of each test workpaper, which rates the control as effective or as having a deficiency, a significant deficiency or a material weakness. That conclusion also states its basis, the impact of exceptions and any compensating controls considered, and it follows an execution record covering the population, the sample, per-item results and fully described exceptions.

In the skill's definition, a deficiency exists when the design or operation of a control does not allow management or employees, in the normal course of performing their assigned functions, to prevent or detect misstatements on a timely basis. Three questions guide its evaluation: how likely the failure is to result in a misstatement, how large that misstatement could be, and whether a compensating control mitigates the deficiency.

A significant deficiency is a deficiency, or a combination of them, that is "less severe than a material weakness yet important enough to merit attention by those charged with governance." A material weakness, the higher category, involves a reasonable possibility that a material misstatement will not be prevented or detected on a timely basis.

The skill gives four indicators of a significant deficiency. The potential misstatement is more than inconsequential but less than material. The likelihood of a material misstatement is more than remote but less than reasonably possible. The control is a key control, and compensating controls do not fully mitigate its deficiency. Finally, individually minor deficiencies together represent a significant concern.

Significance and materiality depend on context and are ultimately assessed by auditors, as the skill itself notes, and it offers no audit or legal advice.